Four things never appear when a Claude Enterprise organization pulls the transcript of a session from a user's machine through the Claude Compliance API: thinking blocks, tool definitions, MCP server configuration and the system prompt. In the system prompt's place is a message reading `[system prompt content not shown]`, normally one for each session and absent from sessions without available content. Code can recognize that stand-in by its `provenance` value, `{"type": "synthetic_marker"}`.